An HTTP 400 response to an attempt to edit a service account in the Claude API can mean that the account has been archived. Archived service accounts, like all service accounts, are named non-human identities in an organization, but they cannot be updated. A request to replace an archived account's description or role is rejected with status 400 by the Update Service Account endpoint, `POST /v1/organizations/service_accounts/{service_account_id}`.